Querying the activity feed endpoint for an organization's audit logs on the Claude Platform calls for an admin API key. Before that key is created and put to use, the organization has to ask its Anthropic account team to turn the feature on. This order, enablement through the account team followed by key creation and then queries, is how Anthropic's March 30, 2026 announcement describes getting started with the Compliance API.